**I'm building a research agent on the Claude API that fires off many lookups and uses only a sliver of each result. Is there a way to stop paying for all the raw output?**

Look at programmatic tool calling. With it, Claude runs several tool calls from code, and only the filtered result enters the context, so the bulky intermediate output does not become input for the model to read.

The feature's documentation reports 24% fewer input tokens on agentic search benchmarks, along with a higher score. That figure comes from those benchmarks, so measure your own agent rather than assuming the same saving. Like other token-trimming levers on Claude Platform, it interacts with prompt caching and should be judged by its net effect on cost.